**Why Claude cannot switch a TRES rollup rule on or off**

A user who asks Claude to turn a rollup rule on or off in TRES Finance is asking for something the API does not directly offer. With the tres-rollup-rules skill from the TRES Finance plugin for Claude Code, Claude can list and create rules and delete pending ones, but it has no call for activating or deactivating them. That job belongs to the TRES backend processing pipeline.